Emem is a plugin that appears in the Claude marketplace, at claude.com/marketplace/plugins/emem. Its listing sums it up in one phrase: "Signed-in memory for AI agents, grounded in the physical world." The description has three parts. The plugin supplies memory, the memory is meant for AI agents and is tied to a sign-in, and the listing connects it to the physical world.